Since the company put a new proxy in front of its model traffic, network administrator Oleg has been getting tickets. Developers in Claude Code's auto mode, where a classifier checks actions before they run, see a notice ending "this session isn't eligible."

An LLM gateway or proxy in the path is a usual cause. If it strips or rewrites request headers, drops request fields it doesn't recognize, or edits responses, the server never receives the request for checks or Claude Code never receives the results. When the configuration or the responses identify the gateway, the notice names it.

Oleg should have the proxy forward the `anthropic-beta` header and the `safeguards` body field unchanged. On the Amazon Bedrock InvokeModel format, the `anthropic_beta` body field replaces the header. Responses must keep `safeguard_results`, with no dropped fields or rewritten tool-use IDs.